**`auto` versus `always_ask`**

`auto` and `always_ask` are values of `permission_policy` (Java and PHP: `permissionPolicy`; C# and Go: `PermissionPolicy`), which Claude Managed Agents (beta) sets tool by tool to control approval of risky actions. Most tools should use `auto`. Switch a tool to `always_ask` under either of two conditions: you cannot undo the changes it makes outside the sandbox, or relayed end-user text alone should not make it run.